While planning a recipe and meal-planning product for restaurants, a developer adds Claude API user profiles so that Anthropic can tell each restaurant's traffic apart. The backlog also holds a ticket to build a "connect to Anthropic" button, and nobody is sure it is needed.

That button would create a Verification Portal enrollment link, which lets an end customer connect its user profile to its own Anthropic organization. The purpose is to let a program the customer is approved for, such as the Cyber Verification Program, apply through the developer's product.

Two situations make the link unnecessary. The first is that no end customer needs an Anthropic program through the platform, which describes these restaurants. The second is that enrollment link creation isn't enabled for the developer's organization. In either case the ticket can be closed without building the flow.